**Adding an encryption key to the MCP Inspector's secrets file went fine, so I figured swapping it for a new key would be just as harmless. Now all my secrets look empty. What happened?**

Those two operations are not equivalent. Adding a key to a plaintext file is safe, because the MCP Inspector upgrades the file in place on its next write. Changing the key, or losing it, leaves a file that no longer decrypts. The Inspector reads such a file as empty and refuses to overwrite it.

You have two ways out. Restore the original key, supplied through `MCP_INSPECTOR_SECRET_KEY_FILE` or `MCP_INSPECTOR_SECRET_KEY`. If that key is gone, delete the secrets file and enter the values again.